**Q: I'm building test fixtures for our agent loop and need a fake response in which Claude uses the async-tools wait tool. What should the mock contain?**

**A:** On the Claude Messages API, model it on any call to a tool that your application runs: a `stop_reason` of `tool_use` and a `tool_use` block named `wait`.

```json
{ "type": "tool_use", "id": "toolu_02", "name": "wait", "input": { "timeout_seconds": 120 } }
```

Add a second fixture without `timeout_seconds`, since that input is optional and Claude may omit it. When it's present, Claude is limiting that one wait. The API doesn't act on the value, so your loop is what has to respect it. A fixture with no async call running is also useful: once `wait_20261101` is in `tools`, Claude can call `wait` in any response.